A fintech company's admin dashboard has a button that retires a project from its Claude Enterprise organization. Every failure shows the same "could not delete" banner, and operators cannot tell whether to wait, retry or investigate.

For a project in the new projects experience (`is_coordinated` is `true`), the response from the Compliance API's Delete project endpoint points to the kind of problem:

| Response | Situation |
| --- | --- |
| 403 | Delete refused by organization settings |
| 409 | Sessions block the delete |
| Timeout, 429, or 5xx | Partial deletes and retries |

The dashboard can branch on these three groups. On a 409 nothing was deleted; the session of a thread connected to the owner's computer is one possible blocker. For a timeout or 5xx, repeat with backoff. For a 429, wait at least `retry-after` seconds. A response carrying `x-should-retry: false` should not be repeated.